**`gate.yml` in pr-review-crew**

`gate.yml` is the hard gate offered by the pull request review crew quickstart (`pr-review-crew`) in Anthropic's claude-quickstarts repository. It moves `review-crew / people`, the check that counts how many people have approved a pull request, away from the GitHub Actions app that every workflow shares and onto the repository owner's own GitHub App. The workflow is installed by copying the file `ci/gate.yml` into the repository's `.github/workflows/` folder.